**Why does pip refuse to install the Python Agent SDK on my Ubuntu machine?**

*I ran `pip install claude-agent-sdk` on a fresh Ubuntu box and got `error: externally-managed-environment`. Did I get the package name wrong?*

The name is right: the Python Agent SDK is the `claude-agent-sdk` package. The failure comes from where you tried to put it. On recent Debian, Ubuntu, and Homebrew Python installs, running `pip install` against the system Python stops with exactly that error. Create a virtual environment, activate it, and install the package there:

```bash
python3 -m venv .venv
source .venv/bin/activate
pip install claude-agent-sdk
```

The first command creates the environment in a folder called `.venv`, the second activates it, and the third installs the SDK into it.